A new todo can't be filed under its task ID at the moment it is requested, because the input of a `TaskCreate` call has no ID in it. Trackers written with the Python Agent SDK bridge the gap by pairing call and result: the `id` of the `ToolUseBlock` matches the `tool_use_id` of the later `ToolResultBlock`. Between those two events, the task's `subject` and `activeForm` (the label shown while it is active) wait in a dict keyed by `block.id`. The tracker calls this dict `pending_creates` and removes the entry when the result comes in.

```python
def handle_tool_result(self, block: ToolResultBlock, tool_use_result):
    create = self.pending_creates.pop(block.tool_use_id, None)
```